**Runner updated, sessions still on another version**

If sessions on an updated Claude Code self-hosted runner keep running a different version, check whether the runner launches a separate Claude Code binary for them. Sessions take the version of whichever binary starts them, so a separate one needs updating alongside the runner every time. Two settings produce this arrangement: the `--exec-path` flag and a `command` hook. Team and Enterprise plans have access to self-hosted environments in public beta.